**Q: The `wrangler.jsonc` in my Cloudflare MCP template has a `durable_objects` block. So I guess I have to learn Durable Objects and write code against them before my server works?**

You don't. The Cloudflare Workers reference in the `build-mcp-server` skill, part of Anthropic's mcp-server-dev plugin, calls that block boilerplate. It ships with the template:

```jsonc
"durable_objects": {
  "bindings": [{ "class_name": "MyMCP", "name": "MCP_OBJECT" }]
}
```

`McpAgent`, the Cloudflare wrapper that your `MyMCP` class extends, uses Durable Objects to store session state, and you don't interact with them directly. The block does need an edit if you rename the `MyMCP` class: `class_name` here and `new_sqlite_classes` in the migrations entry must both be updated to match.